A mobile developer keeps a text file of project rules open beside his terminal and pastes it into Claude Code whenever a long conversation gets summarized to free up space, a step called compaction. A hook, meaning a shell command that Claude Code runs on a lifecycle event, can do the pasting for him. He adds this to `.claude/settings.json` in the project root:

```json
{
  "hooks": {
    "SessionStart": [
      {
        "matcher": "compact",
        "hooks": [
          {
            "type": "command",
            "command": "echo 'Reminder: use Bun, not npm. Run bun test before committing. Current sprint: auth refactor.'"
          }
        ]
      }
    ]
  }
}
```

After each compaction, the printed reminder goes into Claude's context. The text doesn't have to be fixed: any command that produces dynamic output can take the place of the `echo`. With `git log --oneline -5`, for instance, Claude sees the recent commits.